`HTTPS_PROXY`, when set through Helm for a Claude Enterprise MCP tunnel, is recorded in two places: the pod spec and the Helm history. Credentials therefore must stay out of the forward proxy address, which should look like this:

```yaml
- {name: HTTPS_PROXY, value: "http://proxy.example.corp:3128"}
```

Where your network's forward proxy requires credentials, the preferred solution is a proxy rule that admits the tunnel stack without them.